**I like to know what's under the hood before I add a connector. Which tools does Jotform expose in Claude for building and changing forms?**

The Jotform connector's listing in the Claude marketplace names eight tools in that area: `create_form`, `edit_form`, `create_quiz`, `clone_form`, `create_smart_pdf_form`, `open_form_builder`, `display_form` and `assign_form`. They are part of a larger set that also includes tools for submissions. The listing gives these names without individual descriptions or parameters. What it does describe is the overall workflow, in which you explain in conversation what you want to collect or change, and Jotform generates or updates the form.